The `group_by` parameter of the Usage and Cost Analytics API takes two values for project reporting, which is in beta for Claude Enterprise organizations. `claude_project_id` groups by claude.ai project. `tags.claude_project[cost_code]` groups by the value of a project tag, a label that the organization sets on a project. A request can include one of them or both, as this Python argument does:

```python
group_by=["claude_project_id", "tags.claude_project[cost_code]"]
```

Replace `cost_code` with your own tag key. The `claude_project` part is fixed and must stay as written.